The Pennylane connector for Claude lets a user ask Claude questions about data kept in Pennylane, the accounting and financial management platform. Topics include invoices, bank transactions, the ledger, financial statements and VAT. Two limits apply to what Claude gets: the access is read-only, and it reaches only the data that the signed-in user is already able to see inside Pennylane.